**The team's `AGENTS.md` is harmless today. Does version one still need special handling?**

*Anyone on the project can edit it, but I've read the current text and it's fine.*

The test is who can change it and whether your user would expect Claude to trust it. If others can edit it and the user wouldn't expect that trust, it goes only in a `tool_result` block, the first version included. Stored memory follows the same rule.

That excludes system messages, which Claude follows as your own instruction, the text of a user message and, in new conversations, the top-level `system` field. Two cases are different: a file the user expects Claude to follow can go in a user message, and an instruction file that only you control can go in a system message.